**Rules for using `project_ids[]`**

The `project_ids[]` filter on `GET /v1/compliance/apps/sessions/remote`, which limits the Claude Compliance API list to projects in the new projects experience for Claude Enterprise, comes with these constraints:

* The request covers exactly one organization. With a key that reads several, send the project's `organization_uuid` as the sole `organization_ids[]` value.
* `user_ids[]` cannot be used alongside it.
* The named projects may hold up to 5,000 sessions in total.

Violating any one of them returns a 400.